# TypeScript and Python Setup Problems Compared: Agent SDK Development Plugin

Ashwin Bhat of Anthropic is the author of the Agent SDK Development Plugin, which lives in the `agent-sdk-dev` folder of the `claude-plugins-official` repository and is listed as version 1.0.1 in its README. Its `/new-sdk-app` command scaffolds a new Claude Agent SDK application in either TypeScript or Python, and the README's troubleshooting guidance names a different setup problem for each language.

| | TypeScript | Python |
|---|---|---|
| Symptom | The project has type errors after creation | Importing from `claude_agent_sdk` fails |
| First point | `/new-sdk-app` already runs type checking automatically | Install dependencies with `pip install -r requirements.txt` |
| Second point | If errors persist, check that the latest SDK version is in use | Activate the virtual environment, if one is used |
| Third point | Verify that `tsconfig.json` matches the SDK's requirements | Confirm the installation with `pip show claude-agent-sdk` |

On the TypeScript side, the remedies concern version and configuration. Because the command has already type-checked the project, lingering errors send the developer to the SDK version and to `tsconfig.json`, the TypeScript configuration file.

For Python, the remedies concern whether the package is present in the environment being used. Both commands run in a shell:

```bash
pip install -r requirements.txt
pip show claude-agent-sdk
```

One naming detail matters in the Python column. The hyphenated `claude-agent-sdk` is the pip package name, while the underscored `claude_agent_sdk` is the name used when importing the SDK in code.